**Troubleshooting: An MCP Standards Track SEP Has Not Reached Final**

*Symptom.* A Specification Enhancement Proposal (SEP), the vehicle for changing the Model Context Protocol (MCP) itself, has not moved to Final status, and its supporters want to know what may be missing.

*Check whether a conformance scenario is required.* Ask two questions. Is the SEP on the Standards Track? Does it have observable protocol behavior? When both answers are yes, the proposal needs a conformance scenario in order to become Final. If none has been written, that gap has to be closed.

*Supply the scenario.* Writing conformance scenarios is one of the recognized ways to help MCP. They belong in the GitHub repository `modelcontextprotocol/conformance`, reachable at https://github.com/modelcontextprotocol/conformance. This repository is distinct from the specification repository, where SEPs themselves are found.

*Contribute a review.* Reading and commenting on open SEPs is another recognized form of help, as is reviewing draft specification pull requests. Anyone may comment on a pull request without holding a role.

*Find out who decides.* If it is unclear who has authority over the next step, the Governance document explains who decides what in the project. The Contributor Ladder answers a different question, namely how a contributor takes on a bigger role.

*Identify the maintainers.* For the names of the people currently maintaining MCP, read `MAINTAINERS.md` in `modelcontextprotocol/modelcontextprotocol`, the specification repository.